**PDF input and the missing scale factor**

PDF input to the Claude API is rasterized on the server, meaning each page is turned into pixels at a size the developer does not control. Converting a returned coordinate to a position on the page needs the dimensions that Claude processed, so coordinates for a PDF can't be mapped back reliably. Rendering the pages to image files in your own code and sending those images removes the problem, since the dimensions are then known and the usual image resize rules apply.